A math-homework helper written in Go logs Claude's answers, and the developer now wants the status code and headers of each reply as well. Her workaround sends a hand-built HTTP request and parses the JSON herself.

The Anthropic Go SDK can provide the raw reply and the parsed message from a single call. The request option `option.WithResponseInto()` takes the address of an `*http.Response` variable and fills it in.

```go
var response *http.Response
message, err := client.Messages.New(
	context.TODO(),
	anthropic.MessageNewParams{
		MaxTokens: 1024,
		Messages: []anthropic.MessageParam{
			anthropic.NewUserMessage(anthropic.NewTextBlock("What is a quaternion?")),
		},
		Model: anthropic.ModelClaudeOpus5_6,
	},
	option.WithResponseInto(&response),
)
if err != nil {
	panic(err)
}
fmt.Printf("%+v\n", message.Content)
fmt.Printf("Status Code: %d\n", response.StatusCode)
fmt.Printf("Headers: %+#v\n", response.Header)
```

`message.Content` still holds the answer, while `response.StatusCode` and `response.Header` supply the values for her log.